**Running tool calls in parallel across session threads**

Tool calls in a self-hosted environment for managed-agents sessions execute one after another unless you change a setting in the beta helpers of the Anthropic TypeScript SDK. Concurrency, once enabled, applies to calls that belong to different session threads, and it is only appropriate for tools that tolerate being invoked at the same time. To enable it, pass a larger number for `maxConcurrentCalls`, or pass `null` to have no limit.